# Questions a reviewer asks about a Claude Code mod

These answers are for administrators reading `claude plugin validate` output for a mod, a plugin that runs code inside Claude Code. The `hooks:` lines show events the mod receives, and the `calls:` lines show mods API methods it uses.

**Validation failed. Won't Claude Code block the mod anyway?**
Not always, since certain failures still let it load. Decline to approve it.

**Is one `hooks:` line and one `calls:` line the whole picture?**
It may not be. Validate on v2.1.323 or later, where long lists spill onto further lines under the same label, and read each one.

**Can the mod use MCP tools without the user being asked?**
Yes, if `$.mcp.call` is listed. It calls a tool on a connected MCP server with no permission prompt.

**Whose account do its model calls use?**
`$.model.complete` uses the user's plan or API key. A separate call, `$.agent.spawn`, starts a subagent through the `Agent` tool.

**Can it speak as the user, or to another session?**
`$.prompt.submit` can send a prompt as the user's own words. `$.session.send` passes a message to another session's, subagent's, or teammate's Claude.

**Can it alter a skill from an MCP server?**
A `skill.prompt` hook can, before Claude reads the text, though a user's mod doesn't run that hook by default where the built-in guard loads. A `session.append` hook can't rewrite rows holding such a skill, or rows the guard passes over. It can rewrite other rows, such as a tool result, before storage.

**Can it change the questions users see?**
With `ui.render{component=AskUserQuestion}`, it can redraw the dialog Claude uses to ask one.